The developer of a read-only codebase explorer keeps a list of forbidden commands and adds to it each time something new slips through. The agent already runs in a container, but the list never feels finished.

For Claude's bash tool (`bash_20250124`), where the application runs the commands Claude requests, validate each command before running it, and use an allowlist rather than a blocklist. A blocklist misses any command it didn't anticipate. An allowlist names what is permitted and refuses the rest. The core of a Python check:

```python
import shlex

ALLOWED_COMMANDS = {"ls", "cat", "echo", "pwd", "grep", "find", "wc", "head", "tail"}


def validate_command(command):
    try:
        tokens = shlex.split(command)
    except ValueError:
        return False, "Could not parse command"
    if not tokens:
        return False, "Empty command"
    if tokens[0] not in ALLOWED_COMMANDS:
        return False, f"Command '{tokens[0]}' is not in the allowlist"
    return True, None
```

This inspects only the first word, so decide separately which shell operators, such as `&&` or `|`, to allow. Validation supplements the container; isolation remains the real control.